A security reviewer at a fintech startup notices a pull request that adds a Terraform provider for Claude resources, and he wants to be sure it points at the real one. The check is a single line. The Anthropic Terraform provider has only one official source address:

```terraform
source = "anthropics/anthropic"
```

For any configuration that uses this address, running `terraform init` installs the provider from the Terraform Registry.

The address matters because of what a provider can see. A provider runs with access to the user's Anthropic credentials, and one installed from any other address could read them. If the pull request names something other than `anthropics/anthropic`, it is not the official provider. The reviewer can also note that the official provider is public beta, pre-release software.